A pass or fail decided by a repository's own test suite, across 370 tasks, is what sits behind one group of coding scores in the Claude Platform cost-and-intelligence guidance. The API measurements came from a plain API agent working under a 128,000-token output cap. This evaluation is private to Anthropic and is called the internal agentic-coding benchmark.